**How to install a Claude Code mod from a marketplace**

A mod is a plugin whose JavaScript or TypeScript handlers change how Claude Code looks and behaves. Installing is one of three ways to get one. The other two are using a built-in mod, such as `/diff`, and making one, either by describing it in a Claude Code session so that Claude writes it or by writing the code yourself.

1. **Check that you trust the source.** A mod is code that runs with your permissions. It can read and write your files, start processes, and make network requests, so install only from authors and marketplaces you trust.

2. **Build the name.** Mods install as plugins, identified by the plugin's name, an `@`, and the marketplace's name. A plugin called `token-chart` in a marketplace called `your-org` becomes `token-chart@your-org`.

3. **Run the install.** Inside a Claude Code session:

```
/plugin install token-chart@your-org
```

Or from your shell:

```
claude plugin install token-chart@your-org
```

4. **Load it into any session that was already open.** After installing or updating from the shell while a session is running, enter this in that session:

```
/reload-plugins
```

5. **Use it on a supported surface.** Mods work in the Claude Code CLI, in the Code tab of the Claude Desktop app, and in the VS Code extension.